A `for` loop over Claude Academy enrollments (members' records in Anthropic's courses) can yield more items than the number passed in the request. Anthropic's Python SDK retrieves additional pages from the Admin API on its own while you iterate, so that number controls page size rather than the total. The argument in question is `limit`. The endpoint serves only Claude Enterprise organizations, and not those with HIPAA readiness enabled.

```python
client = anthropic.Anthropic()

count = 0
for enrollment in client.organization.academy.enrollments.list(
    order_by="updated_at", order="asc", limit=1000
):
    count += 1  # can exceed 1000
```